A data team manager is uneasy that the agent writing a query is also the only one judging whether it is right. He wants a second check before any number reaches a colleague.

Anthropic's warehouse skill skeleton, from its June 3, 2026 article "How Anthropic enables self-service data analytics with Claude," makes adversarial SQL review mandatory. It tells Claude to spawn the `[sql-reviewer]` sub-agent, a placeholder for a separate reviewing agent, for every query before the final answer. Blocking findings must be fixed and then re-reviewed, and Claude is told "do not self-certify."

The manager should weigh the cost. Anthropic reports that a Claude skill aggressively challenging the assumptions behind a potential final answer increased accuracy by 6% within its eval set, but used 32% more tokens and had 72% higher latency.